**Our list of open gaps is getting long and hard to read. Can the regulatory-legal plugin give me something more visual?**

It can offer a dashboard. The gap-surfacer skill in Anthropic's regulatory-legal plugin tells Claude to offer one when the tracker surfaces more than about 10 open gaps, or any time you ask, so you don't have to reach that threshold first. For gap tracking, the offer is shaped around three views: counts by severity, a timeline of gaps by due date, and a sortable grid showing owner, status and last-touched date. The general rules for the offer are in the plugin's CLAUDE.md, under `## Outputs → Dashboard offer for data-heavy outputs`.